No code changes were needed when Anthropic rebranded its developer offerings on September 16, 2025, because SDKs, environment variables, headers, and API endpoints all stayed as they were. Names and URLs are what moved. The Anthropic Help Center became the Claude Help Center (support.claude.com), and Anthropic Docs turned into Claude Docs. Visitors to console.anthropic.com have been sent automatically to platform.claude.com since January 12, 2026, the home of what was the Anthropic Console and is now the Claude Console.